# Design Note: A Portable Client for Managed Agents Update Agent

**Goal.** An internal tool edits Managed Agents agents through Update Agent (`POST /v1/agents/{agent_id}`, sent with the beta header `anthropic-beta: managed-agents-2026-04-01`). It must serve teams on the direct Claude API at `api.anthropic.com`, on Claude Platform on AWS and on Google Cloud (Anthropic managed), each of which has its own form of the request.

**Decision.** The tool has one body builder and three transport adapters.

**The body builder.** A payload like `{"description": "updated", "system": "...", "version": 1}` is the same in all three forms, so this component knows nothing about platforms. Variation is confined to three things: URL, authentication and how the workspace is identified.

**The direct adapter.** It calls `https://api.anthropic.com/v1/agents/$AGENT_ID` and sends `Authorization: Bearer $ANTHROPIC_API_KEY`.

**The AWS adapter.** It drops the API key header and authenticates with AWS credentials, signing the request with AWS Signature Version 4 (SigV4). The workspace is supplied as a header, `anthropic-workspace-id: $ANTHROPIC_AWS_WORKSPACE_ID`, and the path stays `/v1/agents/$AGENT_ID`.

**The Google Cloud adapter.** It writes the project and the workspace ID into the URL, sets the location to `global`, and appends `/v1/agents/$AGENT_ID` after `/invoke`. It leaves out `anthropic-workspace-id`.

**Consequence.** Workspace handling cannot live in shared code as a single "add header" step. On AWS the workspace ID is header data, while on Google Cloud it is URL data, so each adapter receives the ID and decides where it goes.